**I'm new to this. Should I post what Claude writes for each channel as is, or edit it first?**

Plan on adding your own material. The practice that Claude Academy recommends for repurposing content on Claude.ai is to outline with Claude and then personalize. Claude generates the structure of each piece, and you fill it in with insights that are uniquely yours.

To make that editing pass easier, ask Claude for an artifact that shows all of the outputs in one place. Viewing the carousel, thread, emails and other formats together helps you pinpoint which areas need refinement.